A civic-news startup condenses city council agendas with the Claude API. Its founder wants one concrete figure before agreeing to leave the frontier model tier off the list of money-saving options.

One measured migration supplies it: the frontier tier, the one sitting above the default top row of a model × effort grid, cost about 7× as much as the configuration that finally won the cost search. In such a grid, rows are model tiers and columns are effort levels. The figure comes from a single migration, so it shows the likely shape of results and needs re-measuring on the startup's own eval. In practice the founder uses the frontier tier to probe how good the digests can get, and lets the cost-plausibility screen, a projection of each tier's low-effort cost, decide whether it belongs among the cost candidates for this workload.